**Q: Longtime estimator here. How does rfq-to-quote get hours when CAM, our cutting data or our routings are missing?**

The rfq-to-quote skill of the Claude for Manufacturing plugin picks each operation's hours from a ladder: routing, then recorded actuals, then geometry-derived, then first principles. Geometry hours come from a CAM path or a feature path. Without Fusion Manufacturing (CAM), hours come from the feature path only, and the label says so. Without plant cutting data, the CAM path runs on library feeds, labelled `fusion_default`, at rung 4. Without routings and actuals, those tabs are named as missing and the ladder starts at rung 3.